Messages 6 to 8 were never part of the summary request, because they arrived after messages 1 to 5 had already been sent to Claude. Overwriting the whole history with the result, as the regular compaction loop does, would discard them. The correct outcome is four entries: the compaction block in place of 1 to 5, then 6, 7 and 8 untouched. This partial replacement, limited to the messages the request held, defines the swap in background compaction (Claude API, beta).